**Q: I did the quick setup for employment-legal last week. I believe I can upgrade to the full interview later, or redo just one piece. Is that so, and what does full add?**

That's correct. The `cold-start-interview` skill of the `employment-legal` plugin (anthropics/claude-for-legal) offers both commands, and the full interview can be run at any time:

```
/employment-legal:cold-start-interview --full
/employment-legal:cold-start-interview --redo <section>
```

The first runs the whole interview, and the second redoes one part. The full path is described as taking 15 minutes. It adds your real termination review triggers and high-risk flags extracted from prior memos, offer-letter and severance templates, state-specific handbook supplements, worker-classification defaults and leave-tracker integration.